**Q: Can one parsing function cover all the click actions in `computer_toolset_20260801`, or does each have its own fields?**

A single function is enough. Claude's computer use toolset has five click members, `left_click`, `right_click`, `middle_click`, `double_click` and `triple_click`, and their input is identical: an optional `coordinate` given as `[x, y]`, plus an optional `text` listing modifier keys to hold during the click. They differ only in the button used or the number of clicks.

Don't make `coordinate` mandatory in that function. When it's absent, click wherever the cursor currently sits. The `scroll` member follows the same rule: with no `coordinate`, scroll at the current cursor position. So `{"coordinate": [320, 180]}` and `{}` are both acceptable inputs for `right_click`.